A literature review involves finding the relevant papers and then setting out what each one did and found. One plugin in the Claude marketplace addresses both steps: it runs a search over 280M+ research papers and then turns the papers it finds into an evidence table, where AI-generated columns cover each study's methods, results, limitations and datasets. The name of that plugin is SciSpace.